**Briefing for a budget owner: what faster Claude responses are allowed to cost**

Engineering plans to run `/claude-api latency-optimize` on our Claude-based product search assistant. The workflow asks whether cost per task can go up, and that answer is yours.

**Your three options**

- *No extra cost* is the default. Total cost per task stays at or below what we pay today.
- *Up to double today's cost* keeps total cost per task within twice the current figure.
- *No cost limit* makes latency the priority, whatever each task costs.

A separate default covers quality. Under *No drop*, a change is kept only if it scores at least as well as today on our eval (the project's quality test), allowing for normal run-to-run noise.

**Why you may see paid features tested under "No extra cost"**

The limit applies to the total per task and not to each change. A paid lever, meaning a speed option that adds cost such as fast mode or hedged requests, may be tried when it is paired with savings that could bring the total back to today's cost or lower. A smaller model and fewer output tokens are examples of such savings. Only the most promising pairings are tried, and they run inside the testing budget you approve.

**What makes a pairing acceptable**

Two conditions must both hold: the measured total cost per task stays within the limit, and quality holds. A saving that was expected but did not appear in the measurement does not qualify. A lever that fails is described along with its price, so you can see what it would cost.